**`thinking.display` on Claude Haiku 5.5**

`thinking.display` controls whether the text of `thinking` blocks appears in a Claude Haiku 5.5 response. The text is left out unless the value is `"summarized"`. The setting matters because Claude Haiku 5.5, launched on October 7, 2026, has adaptive thinking on by default, so a response can start with `thinking` blocks even when the request never asked for thinking. A separate change in the same model is its tokenizer, which produces more tokens for the same text.